**The advisor's `caching` option as a cost control**

`caching` is an option of the advisor tool (`advisor_20260301`, beta on the Claude API), the feature that lets a faster executor model consult a higher-intelligence advisor model mid-generation. It should not be switched on by default. Enable it only for conversations in which you expect three or more advisor calls, and leave it off when one or two consults are likely.